Marta runs a community rowing club and has already chosen Fibery as the place to keep its work. She knows exactly how the club operates, from signing up new members to scheduling helpers for race days, but she has not yet turned that knowledge into a working setup.

The Fibery plugin, listed in the Claude marketplace on claude.com, addresses this gap. According to its listing, a user describes how their company, team, shop or club works, and the plugin gets it running in Fibery. A club is one of the four kinds of organization that the listing names. Marta would open the listing at https://claude.com/marketplace/plugins/fibery, choose "Add to Claude", and then describe how her club works. The listing adds that the same plugin also audits the user's Fibery workspace, so she can use it later to review what has been built.